Suppose you want two spinner tips in Claude Code under the prefix `Acme tip`: a review reminder free to repeat next session, and a gateway hint that returns only five sessions after it shows and wins ties against priority-`0` tips unshown for as long. A plain string covers the first. The second needs an object with `cooldownSessions` of `5` and `priority` of `2`. Put both in `spinnerTipsOverride` in user settings, on v2.1.247 or later:

```json
{
  "spinnerTipsOverride": {
    "label": "Acme tip",
    "tips": [
      "Run /review before opening a PR",
      {
        "id": "gateway-errors",
        "text": "Seeing 5xx errors? Check the gateway status page first",
        "cooldownSessions": 5,
        "priority": 2
      }
    ]
  }
}
```